`source`, an attribute of the `file` block in the Anthropic Terraform provider's `anthropic_beta_skill` resource, is the path of a file on disk to upload into a Claude skill. It is meant for binary or large files. Terraform state stores only the SHA-256 of such a file. The resource's read-only `source_sha256` map exposes these hashes as lowercase hex, with one entry for each file whose content comes from `source`, keyed by that file's `path`.

```terraform
source = "${path.module}/files/template.xlsx"
```